The prerequisites for Workload Identity Federation (WIF) from Microsoft Entra ID to the Claude API are:

* An Azure subscription in which you may assign managed identities, or configure Entra Workload Identity on Azure Kubernetes Service (AKS).
* Permission to create one app registration and service principal in the Entra tenant, for the shared Claude API audience.
* The tenant ID, shown in the Azure portal under **Microsoft Entra ID → Overview → Tenant ID**.
* Permission in the Claude Console to create service accounts, federation issuers and federation rules for your Anthropic organization.